# Troubleshooting a Claude Academy progress report

These entries apply to reports built on List Academy Enrollments (`GET /v1/organizations/academy/enrollments`), a beta Claude API endpoint where each enrollment shows one member's progress in one Claude Academy course.

**The report cannot retrieve any data.** Check the credential first. The endpoint accepts an Admin API key that has the `read:academy` scope, which can be sent in the header `Authorization: Bearer $ANTHROPIC_API_KEY`. Then check the organization. It must be a Claude Enterprise organization, since Claude Platform (Claude Console) organizations and organizations with HIPAA readiness enabled have no access.

**The status column shows braces instead of a word.** An enrollment's `status` is an object rather than a string, for example `{"type": "enrolled"}`. Read its inner `type` field. Other values include `in_progress` for a member who has started a lesson and `withdrawn` for one who has left the course.

**An unfamiliar status value appears.** Count any status `type` that the report does not recognize as not completed.

**Date parsing fails on some rows.** The fields `created_at`, `updated_at` and `badge_issued_at` hold RFC 3339 timestamps like `2026-12-08T18:04:10Z`. However, `badge_issued_at` is null while the member has no badge, so the parser must handle that case.

**A course name is blank.** The `course_title` field gives the course's current title in English, such as "Claude Code 101", and it is null when the course is no longer offered to the organization. Group rows by `course_id`, which has the `acco_` prefix (for example `acco_tk9do23ky8ac`), and use the title as a label.